Teams moving off a legacy codebase need to learn what the system does, agree on a plan, produce new code, and show that the new code behaves as the old code did. Those four outputs, with the plan subject to the user's approval, are what Anthropic's Code Modernization plugin produces. It runs in Claude Code and appears in the `claude-plugins-official` marketplace under the name `code-modernization`.